**One common shape for browser tool calls**

Code that reads browser tool calls from the beta version of Claude's Messages API (`/v1/messages`) can rely on a shared layout. It has six fields: `type` (default `"tool_use"`), an `id` string restricted to letters, digits, underscores and hyphens by the pattern `^[a-zA-Z0-9_-]+$`, an `input` whose type depends on the tool, the tool's `name`, `toolset_name: "browser"`, and an optional `caller`. The types built this way include `BetaBrowserListTabsToolUseBlock`, `BetaBrowserMiddleClickToolUseBlock`, `BetaBrowserMouseMoveToolUseBlock`, `BetaBrowserNavigateToolUseBlock`, `BetaBrowserNewTabToolUseBlock` and `BetaBrowserReadConsoleToolUseBlock`.

```json
{
  "type": "tool_use",
  "id": "example-id-2",
  "input": {},
  "name": "list_tabs",
  "toolset_name": "browser"
}
```